Memory in Claude Tag is the set of notes Claude saves while working in Slack, and Anthropic stores it for each paired workspace. It has three parts. Claude saves notes for each channel, it saves workspace notes drawn from public channels, and it keeps separate notes for each direct-message conversation. Anthropic lists memory as its own kind of stored data, apart from session transcripts.